Amara, a technical writer, edits documentation in a Code session in Claude Desktop and has never opened a terminal. After an app update, every file edit that Claude attempts is blocked.

Her admin had saved a hook, a setting that runs a command on the user's computer, in the JSON on the Enterprise Admin Console's **Claude Code** page. The hook's program was installed only on developers' machines. In Claude Desktop 19.56994.0 or later, the hooks and restrictions in that JSON also apply in Code sessions, whether or not the person signs in from Claude Code. Hooks saved earlier start to run there.

This hook matches file edits and has `onFailure` set to `block`. In that case the admin must install the hook's program on every computer that runs Claude Desktop, or Claude Code blocks each tool call that the hook matches. The check belongs before users update.